`build-connector` is what the `call-list` skill in Anthropic's Small Business plugin offers when an owner wants the call-list flow to use a tool that isn't connected or listed. It checks the connector directory first and otherwise connects through Zapier, never hand-building against a raw API. Once the connection exists, the tool joins `call-list` like any other optional connector and falls under the same approval gates, the rules that require the owner's say before emails or calendar blocks.